**Q: Picked my laptop. Can Claude find where it's cheapest?**

Claude in Chrome, the browser extension available to all paid plan subscribers, can check multiple retailers to find the lowest current price once you have settled on a product. It fits naturally as a last step after Claude has built a spec comparison for you: stay in the conversation and name your pick. For example: "I think I want the MacBook Pro. Can you check a few sites and find where it's cheapest right now?" Claude then looks at several sites, so you don't have to visit each store yourself to compare prices.